The Drata plugin for Claude lists six tools for evidence, one of the record types in the Drata platform. `Drata_createEvidence`, `Drata_getEvidence`, `Drata_listEvidence` and `Drata_deleteEvidence` create, get, list and delete evidence. Two more tools, `Drata_listEvidenceArtifacts` and `Drata_deleteEvidenceArtifact`, list and delete evidence artifacts. All six names appear on the plugin's Claude marketplace listing.